**Is there a thinking type that skips reasoning in a Claude tool loop but still tells me what the agent is up to?**

Yes, `"between_tools"` fits that description. With this thinking type in the Claude API, there is no reasoning before the first tool call and no reasoning after a tool result. What it does give you after a tool result is progress updates, which come back with text.

The other non-reasoning type, `"disabled"`, returns no thinking at either point, before the first call or after a result. Pick `"between_tools"` when you want those progress updates as the loop advances, and `"disabled"` when you want no thinking at all. If you need actual reasoning around the calls, neither type supplies it, and adaptive thinking is the one to consider.